**On-call runbook: services that use client-side fallback**

Scope: services calling Claude's Messages API through an SDK client that has client-side fallback, the beta middleware that retries refused requests on a list of fallback models.

**Alert: retries are failing in an agent loop.**
Check whether the service uses the SDK tool runner. By default the tool runner uses message threads, and the middleware's retry fails on any request that continues a thread.

**Alert: retries are failing on fast mode requests.**
Look for `speed: "fast"` on the original request. The middleware keeps that fast mode setting on the retry, which can fail when the fallback model lacks fast mode. Remove the setting for the retry.

**Alert: streamed users see refusals with no fallback.**
Note the model and the SDK language. Refusals from Claude Haiku 5.5 carry no credit token for fallback credit, and that limits what the middleware does in a stream:

- TypeScript, C#, Java, Ruby: the refusal is never retried in a stream.
- Python, Go, PHP: the refusal is retried only before any output.

This is expected behavior. Confirm that the service checks the stop reason on the final message, since some refusals aren't retried while streaming.

**Alert: spend rose after a spike in refusals.**
Count the retries and see which models served them; the response names the model that answered. Every retry is its own request, billed at the prices of the fallback model it went to. A request that reaches two fallback models therefore adds two requests. The refusal itself is also billed in some cases.